While testing a quiz app that teaches Claude Platform to new programmers, its developer spots a doubtful answer key. One card claims that HIPAA eligibility in Claude Managed Agents varies by sub-feature, and that requiring approval for every tool call changes it.

The card is wrong. Claude Managed Agents (beta) is not eligible for HIPAA, and this applies to all Managed Agents sub-features. Permission policies, which control which tool calls can run, are one of those sub-features, so choosing `always_ask`, `auto` or `always_allow` makes no difference. The applicable endpoints are `/v1/agents`, `/v1/sessions` and `/v1/environments`.

A neighboring card should keep zero data retention (ZDR) separate. Managed Agents is not eligible for ZDR either, but that status has an exception for self-hosted Managed Agents under Legacy ZDR. The corrected HIPAA card reads: not eligible, across all Managed Agents sub-features.